**Decision guide: how should a plain JSON schema reach Claude?**

Structured outputs on Claude Platform shape Claude's response to a JSON schema. This guide picks a route for sending one.

**Where does the schema come from?** If it is read from a file, extracted from an OpenAPI spec or built while the program runs, send it as raw JSON. That form is meant for schemas with no type in your language behind them. Whatever the route, first remove unsupported JSON Schema features, since they trigger a 400 error, along with non-JSON-Schema keywords like OpenAPI's `nullable`.

**Writing TypeScript?** Wrap the schema in the SDK's `jsonSchemaOutputFormat()` helper, call `client.messages.parse()`, and read `response.parsed_output`:

```typescript
import { jsonSchemaOutputFormat } from "@anthropic-ai/sdk/helpers/json-schema";

const client = new Anthropic();

const response = await client.messages.parse({
  model: "claude-opus-5-6",
  max_tokens: 1024,
  messages: [{ role: "user", content: "Extract the name: John Smith wants a demo." }],
  output_config: {
    format: jsonSchemaOutputFormat({
      type: "object",
      properties: { name: { type: "string" } },
      required: ["name"],
      additionalProperties: false
    } as const)
  }
});
```

An inline schema marked `as const` gives `parsed_output` a type derived from the schema, united with `null`. For an imported or generated schema the type is `unknown`.

**Trying a schema at the terminal?** The `ant` CLI accepts the request as YAML:

```bash
ant messages create <<'YAML'
model: claude-opus-5-6
max_tokens: 1024
messages:
  - role: user
    content: John Smith wants a demo. Was a demo requested?
output_config:
  format:
    type: json_schema
    schema:
      type: object
      properties:
        demo_requested: {type: boolean}
      required: [demo_requested]
      additionalProperties: false
YAML
```

The YAML mirrors the JSON request body, including the `additionalProperties: false` line, and the reply's text content block contains the JSON.